**Design note: why a nightly plugin inventory reads the full list**

A security inventory for a Claude Enterprise organization uses the Plugins API to track two fields on each plugin: `reach`, a one-value summary of how far a version reaches on members' machines and beyond, and `content_scan`, the scan result.

**Decision.** Every run pages through `GET /v1/organizations/plugins?limit=100` until `next_page` is `null`, and reads both fields for every plugin.

**Rejected alternative: filtering on `updated_at`.** The timestamp normally moves for new content or a newly served version, but it has gaps:

- A change limited to `content_scan`, such as a verdict that lands later, leaves it untouched.
- A waiting version, one stored but not yet served, moves it on becoming served and not necessarily on being stored. The job saves `latest_version_id` each run and compares it with the previous value.
- A plugin removed by a Git synchronization or an account deletion vanishes with no event. Its absence from the full list is the evidence.

**Known limits of the list.** On a plugin, `reach` and `content_scan` describe the served version only. When `latest_version_id` and `served_version_id` differ, the job lists the plugin's versions to examine the newer one. Because `reach` is a stored value, it can understate what an older version does.

**Handling missing results.** When all scanned plugins in one response read `scan_unavailable`, results might be unavailable. The job then skips its `content_scan` tests for those plugins that run and records no change. A plugin is flagged if it reads `scan_unavailable` while others do not, or if the reading persists for several consecutive runs.